**I assumed the `fallbacks` parameter works wherever Claude is served. Can I just leave it in my requests when calling through `AnthropicVertex` in Python?**

That assumption doesn't hold here. `AnthropicVertex` is the Python SDK client for Claude Models on Google Cloud (Google managed), the offering Google operates as part of Agent Platform, and server-side fallback isn't supported on it. The `fallbacks` parameter is how server-side fallback is requested, so you can't rely on it with this offering. The replacement is the client-side fallback pattern, in which the fallback is handled on your application's side of the call instead of on the server. Plan for that change if you're moving code over to the Google managed offering.